**Glossary: terms for progress updates in tool-using Claude agents**

These terms belong to progress updates, a beta feature of Claude Platform. The supported models are `claude-fable-5-2`, `claude-mythos-5-2`, `claude-fable-5-1`, `claude-mythos-5-1`, `claude-fable-5`, `claude-opus-5-6`, `claude-opus-5-5`, `claude-sonnet-5-6` and `claude-sonnet-5-5`. Other models write comparable notes as `text` blocks.

**Progress update.** A short note that Claude writes between tool calls. On the supported models it is its own `thinking` block with its own signature, placed right before the `tool_use` or `server_tool_use` block that it introduces. The feature lets an application show users what Claude is doing while Claude's reasoning stays hidden.

**`display: "updates"`.** The thinking display value under which every `thinking` block that has text is a progress update. It needs the `thinking-display-updates-2026-08-18` beta, and without that beta it returns a 400 `invalid_request_error`. The default value, `"omitted"`, leaves update blocks empty.

**Update frequency.** How often the notes arrive. A tool call has at most 1 update before it, and Claude can skip any of them. Two conditions make updates rarer on the supported models: a higher effort setting and a long chain of tool calls.

**Silent step.** A tool-calling step in which Claude wrote no progress update. Anthropic's example "Reminding a quiet agent to send progress updates" has the application count these steps to recognize an agent that has gone quiet.

**Reminder.** The message that the application sends in that example. It is a turn-scoped system message that asks Claude for an update.

**Empty update block.** An update block with no text, which can occur with any `display` value. The interface shows nothing for it.